**Q: I'm new to Anthropic's Legal Productivity Plugin. If I use it to draft a reply to a data subject request, what will it ask me for?**

The plugin's `/legal-response` skill, in the GitHub repository anthropics/knowledge-work-plugins, covers this in Step 4, "Gather Specific Details." That step tells Claude to prompt you for the details needed to customize the response. For a data subject request, such as a request to access or delete personal data, there are five:

- the requester's name and contact information
- the type of request: access, deletion, correction, portability or opt-out
- what data is involved
- the applicable regulation: GDPR, CCPA, CPRA or other
- the response deadline

You can start it with:

```
/legal-response dsr
```

The skill does not provide legal advice, and qualified legal professionals should review the response before it is sent.